# Decision guide: which Claude Code command or setting fits the need

Each entry below pairs a need with the feature of Claude Code, Anthropic's terminal coding tool, that met it and the version in which it appeared.

**You want to configure thinking mode.** Open `/config`, where this configuration moved in 2.0.67. That release also enabled thinking mode by default for Opus 4.5.

**You want prompt suggestions on or off.** Use the toggle that 2.0.71 added to `/config`. Typing `/settings` reaches the same command, because 2.0.71 made it an alias. If you use Bedrock, that version also began honoring `ANTHROPIC_BEDROCK_BASE_URL` for token counting and inference profile listing.

**You need to find a permission rule.** Run `/permissions` and press `/` to filter the rules by tool name, a search introduced in 2.0.67.

**You want Claude to remember something.** Tell Claude to edit your CLAUDE.md. The # shortcut for quick memory entry was removed in 2.0.70, the release that also improved memory usage by 3x for large conversations. Version 2.0.64 added support for the `.claude/rules/` directory, which is documented at https://code.claude.com/docs/en/memory.

**You want to return to a session by name.** Name it with `/rename`, then use `/resume <name>` in the REPL or `claude --resume <name>` from the terminal. Named sessions date from 2.0.64.

**Your login shell is not your working shell.** Set the `CLAUDE_CODE_SHELL` environment variable, added in 2.0.65, to override automatic shell detection.

**You want your own `@` file search command.** Use the `fileSuggestion` setting, also from 2.0.65.